**Q: I embedded my whole corpus with Voyage and never set `input_type`. A colleague says those vectors still work with new ones where it is set. True?**

Your colleague is right. `input_type` is the Voyage AI argument that marks text as a `query` or a `document`, and the embeddings guide in Anthropic's Claude Cookbooks says that embeddings generated with and without it are compatible. The guide does still recommend using it for retrieval and search use cases: specifying `input_type` when you encode queries or documents is meant to enhance retrieval quality. The argument is optional and defaults to `None`, which has the embedding model encode the text directly.